**CrowdStrike and Claude Opus: what's the offering?**

CrowdStrike's Frontier AI Readiness and Resilience Service pairs Claude Opus with CrowdStrike's AI Red Team Services and its proprietary agent frameworks. It continuously hunts for latent zero-days (previously unknown vulnerabilities) in customer applications, validates findings, and accelerates remediation before new code reaches production. Anthropic's May 21, 2026 article described CrowdStrike's platform as trusted by more than 60% of the Fortune 500. Mark Manglicmot, CrowdStrike's Global VP of Consulting Services, said: "Frontier models like Anthropic's Claude Opus are giving defenders a capability advantage that didn't exist a year ago, pushing vulnerability management all the way to the left."